Projects in the new projects experience are not all returned by the Claude Compliance API. A 404 for such a project therefore does not prove that the project is gone, and it does not prove that the project's files are gone either. The usual reading of a 404 that names a resource, that it was deleted or never existed, cannot be relied on for this kind of project.